**What gotchas should I plan around before adding memory stores to our agents on Claude Platform on AWS?**

Two restrictions apply. Memory stores are the beta Claude Managed Agents feature for persistent memory across sessions, and Claude Platform on AWS offers them for all models.

First, a session that runs on a self-hosted environment can't attach a memory store on this platform, so check which environments your sessions use before you design around shared memory.

Second, a memory store call returns a 400 error if it carries `managed-agents-2026-04-01` alongside `agent-memory-2026-07-22`. The required beta header for memory store calls here is `agent-memory-2026-07-22`, and `managed-agents-2026-04-01` belongs on session endpoints. Don't copy Amazon Bedrock's header rule: Bedrock uses `managed-agents-2026-04-01` for memory store requests, and Claude Platform on AWS doesn't.